Twenty-four hours is the deadline Anthropic recommends for patching an internet-facing application, counted from the moment an exploit becomes available. Other vulnerabilities should be patched within days. Anthropic offers these timelines because it sees the window between a published patch and an available exploit shrinking, and it lists them in its post "Preparing your security program for AI-accelerated offense."